**Q: Flattening ASM to CSV with the Bio-Research plugin keeps every field, right? I assumed the schema version would get its own column.**

No, some fields are dropped on purpose. When the instrument-data-to-allotrope skill in Anthropic's Bio-Research plugin flattens hierarchical ASM JSON into a table, it intentionally omits top-level ASM metadata. That includes `$asm.manifest`, which carries the model version and schema URIs, and root-level fields outside the technique aggregate document (the block with a name such as `cell-counting-aggregate-document`). The omission keeps the output focused on experimental data.

For anyone who needs schema version tracking for compliance or audit purposes, the skill's flattening guide suggests two options: consider storing the original ASM JSON alongside the flattened CSV, or modify the flattening script to include those fields.